**The `mcp_instructions` row in `getContextUsage()` (TypeScript Agent SDK)**

`mcp_instructions` identifies one row of the `categories` array that `getContextUsage()` returns in the TypeScript Agent SDK. `categories` holds per-category token totals for the session's context, and this row counts the tokens taken up by MCP server instructions. Those instructions are usage notes that a connected MCP server supplies and that Claude Code then adds to context. The name `mcp_instructions` appears in the row's `id` field, which requires Agent SDK v0.3.304 or later.